**Timeline: from etoro's first Claude agents to the launch of etoro Edge**

This chronology of 2026 at etoro, the social trading and investing platform, follows Anthropic's customer case study.

**January: a CEO's agent fleet exposes a bottleneck.** Founder and CEO Yoni Assia began running his own fleet of Claude agents. Non-developers using those same agents were then shipping working prototypes faster than the engineering team could review them. The difficult task became converting those ideas into reviewed, compliant product at the pace the company's plan required.

**January 2026: engineers choose their models.** "We realized that Opus was good enough to do a big part of the initial building process," Assia said. The team selected Claude Opus 4.6 and Claude Opus 4.8, used through Claude Code, to write most of etoro's new mobile app. Assia pointed to judgment as the reason: "We feel it has the best taste and decision-making capabilities."

**One week of autonomous work: the Edge skeleton.** etoro Edge is a pro-grade, customisable desktop workspace for active traders that combines market monitoring, research, trading, and portfolio management. Agents built the whole skeleton of the app autonomously for one week, after which people, aided by agents, took over and refined it.

**May to July: refinement.** Three engineers and Claude carried Edge through thousands of commits.

**July: launch.** By etoro's account, AI wrote 100% of Edge's code while engineers oversaw every change, and a platform like it would once have taken more than a year to build.

**After launch.** The case study reported that Edge usage had grown every month since launch.